**Check the environment before the first message read**

Signing in or configuring federation isn't the last setup step for reading Safety Case messages on Claude Platform. The CLI and SDK take the `flagged_messages:read` token from those settings, but certain environment variables override it. A workload that reads flagged messages through the beta Safety Cases API, or a terminal where you do it by hand, should have every such variable unset. The two to look for first are `ANTHROPIC_API_KEY` and `ANTHROPIC_AUTH_TOKEN`.